**Is it true that Wiz's Opus pentesting numbers came from real customer environments and not a lab?**

Yes. In Anthropic's May 21, 2026 article on Claude Opus security partners, Wiz's results were labeled as coming from customer production. Wiz reported that Wiz Red Agent, its AI-powered attacker that uses Opus, was running continuous penetration testing across more than 150,000 production assets a week. It was surfacing thousands of validated high- and critical-severity findings weekly with zero false positives. Each finding was validated with proof of exploitability and with business context from the Wiz Security Graph. These figures are Wiz's reported early results as of that date.